**String-level path checks for the memory tool**

A memory tool handler, meaning the application code that carries out Claude's file requests on the Claude API, should inspect the text of each incoming path. Confirm that it starts with `/memories`. Reject it if it contains `../`, `..\\` or another traversal pattern. Watch as well for URL-encoded traversal sequences such as `%2e%2e%2f`. These checks sit alongside resolving the path to canonical form and verifying that it stays within the memory directory.